**`.addBeta()`, `.add_beta()`, `Betas` and `betas` in a computer use migration**

`.addBeta()` is the Java SDK's way to attach a beta header to a Claude API request. Rust spells it `.add_beta()`, C# and Go use `Betas`, and the remaining SDKs use `betas`. The earlier computer use versions, `computer_20251124` and `computer_20250124`, need their beta header passed this way on every request. Upgrading to `computer_toolset_20260801` removes that computer use beta setting. The same upgrade moves the Messages API call out of the SDK's beta namespace and onto the standard client.